Two department heads disagree over an AI pilot. One thinks rules will bog it down, and the other wants to judge it only by hours saved.

Thomson Reuters CTO Joel Hron addressed both positions in a Q&A with Anthropic about Cowork, the product that lets Claude complete tasks autonomously using local files. On rules, he argued that governance is an enabler: clear guardrails, approved connectors to other systems and explicit expectations around human validation "allow you to move faster, not slower." On measurement, he advised looking beyond time savings, because some of the most important gains come from enabling higher-quality work and new workflows that were previously impractical. Both points were part of his advice to other large enterprises considering a Cowork rollout.